**What must my own CA cert look like for MCP tunnels? Can I upload a bundle?**

*Using in-house PKI with MCP tunnels on Claude Platform, research preview.*

A bundle won't qualify. The CA upload must be one PEM-encoded certificate no larger than 8 kB. It also needs these extensions:

- `BasicConstraints` with `CA:TRUE`, and the extension must be marked critical.
- `SubjectKeyIdentifier`, which must be present.
- `KeyUsage`, which must contain `keyCertSign`.

The `SubjectKeyIdentifier` matters later as well, because the server certificate's `AuthorityKeyIdentifier` has to match it. Validity-period, key-size and signature rules apply in addition. These checks are yours only with your own PKI, as the MCP tunnels setup component generates a compliant CA automatically.